**Three skills compared: account audit, display review and AMC measurement**

The Amazon Ads Optimizer – Automations.app plugin, found in the Claude marketplace, includes skills that differ in what they examine and in what they hand back. The table compares three of them as the plugin's listing describes them. AMC refers to Amazon Marketing Cloud.

| Skill | What it works on | What it produces |
|---|---|---|
| `amazon-ads-account-audit` | An Amazon Ads account export | Measurable opportunities across campaign types, budgets, targeting and retail readiness |
| `amazon-ads-display-review` | Amazon display campaigns, reviewed by goal, audience and attribution | Suggestions for non-mutating optimization tests |
| `amazon-ads-amc-measurement` | Authorized aggregate outputs and known datasets | Privacy-safe Amazon Marketing Cloud measurement briefs |

Scope is the clearest difference between the first two. The account audit reads an export of the account and searches for opportunities across campaign types, as well as in budgets, targeting and retail readiness. The display review concentrates on one kind of campaign and judges it on three points: the goal, the audience and the attribution.

The AMC measurement skill differs in kind. Where the other two review something, this one designs a brief for measurement in Amazon Marketing Cloud.

Each description carries a qualifier worth keeping in mind. The opportunities from the audit are "measurable." The tests from the display review are "non-mutating." The briefs from the AMC skill are "privacy-safe," and they are built from aggregate outputs that have been authorized and from datasets that are known.